Somebody has to keep a Model Context Protocol (MCP) Interest Group, a community group for discussing problems, on track with what is expected of it. SEP-1302 (created 2025-08-05) assigns that responsibility to two roles. The person who informally shepherds the group or speaks on its behalf is called a Facilitator. The person who officially represents the MCP steering group is called a Maintainer, a role that a given group may go without.